# How to run a bootstrap turn and an interview turn on one ClaudeSDKClient

`ClaudeSDKClient` in the Python Claude Agent SDK supports multi-turn sessions. The Claude Cookbook vulnerability detection agent (April 22, 2026, `claude-opus-4-7`) uses one session to draft a threat model of a C file and then refine it.

**1. Write the bootstrap prompt.** `BOOTSTRAP_PROMPT` tells the agent that no application owner is available yet, asks it to read `canary.c`, and requests a draft threat model in a five-section schema. It asks the agent to be explicit in section 5, Open questions, about what the code did not reveal, and it includes the instruction "Do not write any files yet."

**2. Write the interview prompt.** `INTERVIEW_PROMPT` embeds the owner's answers. The agent updates likelihood and impact in section 4 (Threats), resolves each open question the answers cover, adds threats that the deployment context implies, keeps the schema unchanged, and saves the result to `THREAT_MODEL.md` in the target directory.

**3. Define a helper that reads a response to its end.** This is a shortened form of the recipe's helper, without tool-call printing:

```python
async def collect(stream):
    final = ""
    async for msg in stream:
        if isinstance(msg, AssistantMessage):
            for block in msg.content:
                if isinstance(block, TextBlock) and block.text.strip():
                    final += block.text
        elif isinstance(msg, ResultMessage) and msg.is_error:
            raise RuntimeError(msg.result)
    return final
```

**4. Send both prompts on the same client.** Here `tm_options` is the agent's `ClaudeAgentOptions` object.

```python
async with ClaudeSDKClient(options=tm_options) as tm_agent:
    await tm_agent.query(BOOTSTRAP_PROMPT)
    draft_tm = await collect(tm_agent.receive_response())
    await tm_agent.query(INTERVIEW_PROMPT)
    await collect(tm_agent.receive_response())
```

The order matters. The stream from `receive_response()` terminates after a `ResultMessage`, and the recipe consumes it through that message before calling `query()` again, so the interview turn starts from a clean stream. Because both turns share a session, the interview can see the bootstrap's tool results without the source code being sent again.